Yasmin added a third tool server to her game studio's shared configuration by hand. After restarting Claude Code, the two older servers worked as usual and the new one was absent, which left her staring at JSON that looked fine.

This pattern points to a malformed entry. When `.mcp.json`, the project-root file that defines MCP (Model Context Protocol) servers, contains a bad entry, Claude Code skips that one and still loads the rest. To find the mistake, Yasmin runs this from her shell:

```bash
claude mcp list
```

The output includes a parse warning that names the offending field. She corrects that field, saves the file, and starts a new session, since Claude Code reads `.mcp.json` at startup. A malformed entry is also one of the common reasons the `/mcp` panel shows `No MCP servers`.